**Q: I sent `tasks/cancel` and the server acknowledged it, so the job is definitely dead now, right?**

Not necessarily. In MCP Tasks, the Model Context Protocol extension for asynchronous operations, a client may send `tasks/cancel` at any time, but cancellation is cooperative. The server acknowledges that you want the task stopped, yet it has no obligation to halt the work. An acknowledgment therefore doesn't prove the operation ended, and the job may keep running.

Don't design your client around a guaranteed stop. To learn what happened, check the task's status with `tasks/get`, which reports the current state and, once the task is terminal, whether it is `completed`, `failed` or `cancelled`.